**Does "limited" networking in a Claude Managed Agents cloud environment have settings for package managers and MCP servers? What does that config look like in TypeScript?**

It has a flag for each. `client.beta.environments.create` takes a `name` and a `config`. Inside `config`, `type: "cloud"` selects a cloud environment, and the `networking` object combines `type: "limited"` with the flags `allow_package_managers` and `allow_mcp_servers`:

```typescript
const environment = await client.beta.environments.create({
  name: "build-env",
  config: {
    type: "cloud",
    networking: { type: "limited", allow_package_managers: true, allow_mcp_servers: true },
  },
});
console.log(environment.id); // env_...
```

The returned `environment.id` starts with `env_`, and it is the value that `client.beta.sessions.create` expects in `environment_id`. Unless you must provision programmatically, the recommended approach is a version-controlled environment file synced with `ant apply`.